The claude-tag-oncall charts reference requires a comparator on every volume graph, its chart of the one metric an incident moved. One option is the same weekday of a pre-incident reference week, drawn as a dashed grey overlay. The other is a counterfactual band, meaning "what it would have been", used where one can be computed. When a band cannot be measured, it gets a conservative floor and an "at least" label, and the reference forbids "a point estimate dressed as a measurement".